**Which Claude model was quickest to respond around July 2024?**

Claude 3 Haiku. In the recorded evaluation of the Claude Cookbook guide on retrieval augmented generation (RAG), published July 2, 2024, both the reference answer and the generated answer stated that Claude 3 Haiku had the fastest comparative latency among Claude models, and the judge marked the generated answer correct. Claude 3 Haiku was also the model that generated answers in the guide's recorded run, with Claude 3.5 Sonnet acting as judge. The ranking describes the models being compared at that date and makes no claim about models released later.